**An empty result is not a failure: the MCP weather example in TypeScript**

Asking for alerts in a state with none active, say CA, gives back the text `No active alerts for CA.` for the model and `{ alerts: [] }` as structured data for applications. Nothing is thrown, because the TypeScript Model Context Protocol (MCP) weather server counts zero alerts as an empty list. An error is reserved for the case where the weather service request itself fails. The tool with this behavior is `get_alerts`, and it picks the message with this expression, where `formatAlert` formats each alert:

```typescript
alerts.length === 0
  ? `No active alerts for ${stateCode}.`
  : alerts.map(formatAlert).join("\n---\n");
```